A `claude-opus-5-6` deployment on Microsoft Foundry gives you Claude Opus 5.6 at standard speed. On that platform the deployment determines the speed, in place of the `speed` parameter. Anyone migrating from Claude Opus 5.5 who still needs fast mode on Microsoft Foundry should hold on to the existing `claude-opus-5-5-fast` deployment.